The extracted release archive is the working directory for a Kubernetes install of self-hosted Claude Managed Agents: every install command runs from its top directory. Access to the download is requested from your Anthropic account team. Members of a Claude Console organization that has already been given access take a different route, signing in to the Claude Console at https://platform.claude.com and switching to that organization.